**Keeping the MCP Inspector's secret key out of `docker inspect`**

Anyone able to run `docker inspect` or `docker exec` can read an encryption key given to the MCP Inspector container as an environment variable, which is what `-e MCP_INSPECTOR_SECRET_KEY=…` does. The key for the Inspector's secrets file should therefore enter the container as a file, and it has to be identical from one run to the next. Mount the key file, then put its in-container path in the variable `MCP_INSPECTOR_SECRET_KEY_FILE`.